**invoice-chase: one email per customer**

The invoice-chase skill, from Anthropic's small-business plugin, tells Claude never to draft two separate reminders to the same customer in one batch. When a customer has several overdue invoices, Claude is to consolidate all of them into a single email that states a total amount and lists the invoice numbers. The skill's stated reason is that two emails to the same person in one batch look disorganized and may trigger a spam filter.